# Pull Request: Fail Loudly on Prefix Mismatch (Python SDK)

**Why.** Traffic is split between Claude Opus 5.6 and Claude Sonnet 5.5, and our history editor sometimes rewrites earlier messages. That fails the Claude API's prefix check, which tests each returned thinking block against the `system`, `tools`, and messages that came before it. Because we aren't append-only and leave `prefix_mismatch_behavior` unset, we must currently support two behaviors: catching the 400 error, and watching for failing thinking that got through to Claude. Checking which case a request gets is possible, but both paths would still be needed.

The silent path is the one to remove. On Claude Sonnet 5.5 (likewise Claude Fable 5.1, Claude Opus 5.5, and Claude Haiku 5.5), a failure without an error means the blocks are billed as input and the model relies on reasoning about content that is no longer the same.

**What changes.** All requests now set `"error"`, so any failure is a 400 error we catch. The Claude Opus 5.6 call:

```python
response = client.beta.messages.create(
    model="claude-opus-5-6",
    max_tokens=16000,
    thinking={
        "type": "adaptive",
        "block_binding": {"prefix_mismatch_behavior": "error"},
    },
    messages=messages,
    betas=["thinking-binding-controls-2026-08-01"],
)
```

**Recovery.** An error stating that a block `is bound to a different conversation` identifies a failed prefix check (the "conversation check" in the API reference). We flag that conversation and send `"drop_block"` on its later requests. Unflagged conversations keep `"error"`, since dropping thinking has a cost and blanket use would conceal failures.

**Notes for ports.** The setting is beta. Java and PHP name it `prefixMismatchBehavior`; C# and Go name it `PrefixMismatchBehavior`. Don't send it with thinking off, which is itself a 400 error.